Landscape analysis is among the tasks the DrugBank plugin for Claude supports. Given a disease area or a drug class, it maps the drugs, targets, trials and sponsors involved. According to the plugin's Claude marketplace listing, the resulting map shows where the area is crowded and where it is underexplored. The plugin draws on DrugBank's Biopharma OS for this data.